SEP-2164, a Standards Track proposal for the Model Context Protocol (MCP) created on 2026-01-28, ends its migration path with a step aimed at the specification itself. The MCP specification should document `-32602` (Invalid Params) as the canonical error code for a resource that is not found, taking the place of the previously recommended `-32002`. The other two steps address SDKs, which should adopt `-32602`, and clients, which SHOULD accept both codes during the transition.